An appliance maker's repair helper pastes the whole service manual into every Claude API prompt, although a typical question about a dishwasher pump touches one chapter. The full manual is part of the input on every call.

Moving the manual behind a tool or a skill cuts that cost. Claude then goes to the reference for the section a question needs, and the prompt no longer carries the entire document.

Two conditions argue for leaving the document in the prompt. The first is that each call needs most of the document, not a section of it. The second shows up in testing: the eval misses cases that hinge on rules the model now has to go looking for. Re-run the eval after the move, compare pass rate and cost per task, and revert the change if accuracy drops.